Every morning Tomás, a graduate student, opens a spare terminal tab and launches his citation-lookup program by hand before starting Claude Code. In the evening he closes the tab. He assumes the tools need that routine.

His program is an MCP server, which supplies tools to Claude, and once it is added with `claude mcp add` the extra tab is unnecessary. What Claude Code stores, in `~/.claude.json` or in a project's `.mcp.json`, is the command that starts the server:

```bash
claude mcp add --scope user citations -- \
  uvx --from "mcp[cli]==2.4.0" mcp run /path/to/server.py
```

Here the saved command is the `uvx ...` part, and `/path/to/server.py` stands for the file's real location. Claude Code runs that command on Tomás's computer each time he starts a session in a project where the server is set up. The server keeps running until he exits Claude Code.